**Annotated Helper: Building Claude Managed Agents Stream Paths in Python**

A team that calls the Claude Managed Agents (beta) stream endpoints over raw HTTP can put the path rules in one function. Live previews, which show assistant text while it is being generated, are requested with the repeated `event_deltas[]` query parameter.

```python
PREVIEWABLE = {"agent.message", "agent.thinking"}

def stream_path(session_id, thread_id=None, event_deltas=()):
    if len(event_deltas) > 100 or not set(event_deltas) <= PREVIEWABLE:
        raise ValueError("invalid event_deltas")
    if thread_id is None:
        path = f"/v1/sessions/{session_id}/events/stream"
    else:
        path = f"/v1/sessions/{session_id}/threads/{thread_id}/stream"
    query = "&".join(f"event_deltas%5B%5D={v}" for v in event_deltas)
    return f"{path}?{query}" if query else path
```

**The validation line.** The server answers with a 400 naming `event_deltas` in two cases: a value outside `agent.message` and `agent.thinking`, or a list longer than 100 values. The check catches both before any request leaves.

**The two branches.** The suffixes differ on purpose. `/events/stream` belongs to the session level alone, and a thread's stream ends in `/threads/{tid}/stream`. Reusing the session suffix yields `/threads/{tid}/events/stream`, an endpoint that does not exist and that returns 404. The function cannot verify IDs, and a mistaken session or thread ID produces the same status.

**What the path does not cover.** The caller has to attach the managed-agents beta header. Thread endpoints are beta-gated: to a request lacking the header they are absent, so even a correct path gets a 404.

**The default argument.** Leaving `event_deltas` empty builds a connection without previews. It delivers buffered events such as the finished `agent.message`, but no `event_start` or `event_delta`. Since the opt-in attaches to a single connection and the session does not remember it, pass the argument on every call that should preview, including reconnects and each additional thread stream.